Every clarifying question in one Claude Agent SDK session uses the same preview format. If a TypeScript app asks for HTML mockups, then a question about card layouts and a later question about color schemes both get HTML wherever an option includes a `preview` field. The reason is that one setting in the query options covers all `AskUserQuestion` questions in the session: `toolConfig.askUserQuestion.previewFormat`.

```typescript
toolConfig: { askUserQuestion: { previewFormat: "html" } }
```